Pilots at a flight school relied on last month's lesson-briefing plugin. The update was saved without its skills becoming usable, a second upload ended the same way, and the developer must decide between continuing and going back.

When a repeated upload to the Plugins API on Claude Platform also returns `registration_pending` (files stored, skills not fully registered with claude.ai), the `x-should-retry` header of that second response decides:

- `true`: the server treats the failure as temporary. Wait for the time in `retry-after` and upload again. Each upload stores one more version, so stop at a limit of your own.
- `false`: stop and contact support with the `request_id`.

Going back is possible after stopping. Set `served_version_id` to an earlier version that worked, and the server registers its skills again. Doing so pins the plugin, which cannot be undone.